**A red test with no obvious culprit**

After merging a colleague's branch, Oskar sees the login tests fail in his library-catalog project. The assertion message tells him little, and the code under test is spread over several modules. He has spent half an hour adding print statements to files chosen by guesswork.

Claude Code, the coding agent that reads a repository and runs commands, can find the root cause without being told which source file is at fault. Oskar only needs to name the failing tests:

```
> the tests in tests/auth.test.ts are failing, can you figure out why and fix them
```

Claude Code reads the test file, traces the code path through the modules under test, identifies the mismatch, and proposes an edit. Once Oskar approves the change, Claude Code re-runs the test suite to confirm the fix.